Reviewing or reproducing an infrastructure change in the Model Context Protocol (MCP) project calls for a record of the configuration and of the change. Keeping such records is one expectation in the charter of the MCP Infrastructure Working Group. Two others accompany it: existing repositories and tools should be the foundation for the group's work, and shared workflows should make creating, managing and removing resources easy.